Prompt caching in the Message Batches API was optimized by Anthropic on January 10, 2025. The Message Batches API processes large batches of Claude API messages asynchronously, and prompt caching stores prompt content so that it can be reused. The stated aim of the optimization was to improve the cache hit rate for the two features used together.